A script that registers, checks, and attaches an Amazon S3 bucket through the Admin API may work at first and then receive a 401 error, because the credential it uses is short-lived. The fix is to get a new one. For customer-owned storage in the Enterprise Frontier Safeguards beta, every such request needs a token belonging to an account with the admin role, and the token's scope must be `org:admin`.